While debugging a customer support assistant, an engineer adds a line that prints every variable handed to each agent container. A colleague also suggests caching the credentials in a shared file that all containers can read. Both ideas mishandle one value.

The assistant runs on Claude Managed Agents in a self-hosted environment, with one container per session. Each work item claimed from Anthropic's queue has a `work.secret` field, injected into the container as `ANTHROPIC_WORK_SECRET`. It is the per-session credential that the worker inside uses, including for memory stores, the Anthropic-held memory files that the SDK worker downloads and syncs.

Two rules apply. The secret goes only into the sandbox serving that session, which rules out the shared file. It must also never be logged, so the debug print has to omit it. In Python, a line such as this identifies the job without the credential:

```python
print(work.id, work.data.id)
```